Rapid7 Platform MCP is a plugin listed in the Claude marketplace on claude.com. Its listing sums it up in one line: "The MCP for the Rapid7 platform". The stated function is to let an AI product connect to the user's Rapid7 data, and the connection runs through what the listing calls the secure MCP gateway. The marketplace page for the plugin includes an "Add to Claude" link.